A solutions architect is designing an intake tool for a behavioral health provider that has signed Anthropic's Business Associate Agreement (BAA). She has an ordinary first-party Claude API organization and hopes that one retention setting will give her both coverage and Claude Fable 5. On the regular API, each setting gives only one of the two. With zero data retention (ZDR), the regular Claude API is an Eligible Service, meaning the BAA covers it, but it can't access Covered Models such as Claude Fable 5, which require 30-day data retention. A standard API organization with neither ZDR nor the HIPAA configuration can access Covered Models but is not an Eligible Service, so protected health information (PHI) must not go through it. The configuration that offers both is a HIPAA-ready API organization, arranged through the Anthropic account team.